**`"speed": "fast"`**

`"speed": "fast"` is the setting that selects fast mode for an agent in Claude Managed Agents. It is a key of the `model` object, the same object form that carries `effort`, so the agent's `model` cannot stay a bare string. The setting is only for a model that has fast mode. The agent below uses `claude-opus-5-5`:

```json
{
  "name": "Support triage",
  "model": {"id": "claude-opus-5-5", "speed": "fast"}
}
```